Not knowing how to analyze a retirement plan is no barrier to getting it analyzed. It is enough to lay out the circumstances, for example being 52, hoping to retire at 62, holding about $1.2M across a 401(k), Roth IRA and taxable brokerage, earning $185K and $95K as a couple, spending about $8,500 a month and paying off the mortgage in 2031. After asking "Where does this plan break and what are the highest-leverage moves?", the person leaves the choice of method to Claude Opus 5.5, which picks it from the context given.